**Three things a PDF message must state for Claude on Amazon Bedrock**

Sending a PDF to Claude on Amazon Bedrock means supplying three pieces of information: the file type, a filename with the extension dropped, and the file's bytes. Each piece has its own key, namely `"format"`, `"name"`, and `"source"`, and all three keys are required inside the `"document"` object. For `earth.pdf`, the Python code reads:

```python
with open("./earth.pdf", "rb") as f:
    file_bytes = f.read()

block = {"document": {"format": "pdf", "name": "earth", "source": {"bytes": file_bytes}}}
```